The `gaps` and `paper_requests` fields are where sub-agents of Anthropic's Clinical Trial Forecast skill report missing information. The skill tells them never to fill a gap from memory as if it came from a source. A sub-agent instead says what is missing in the `gaps` field, and when one specific paper would settle the question, it also lists that paper in `paper_requests`.